**Lab exercise: audit your Claude API agent before picking a context feature**

Claude Platform offers four ways to manage the load that tools place on an agent, and they act at different points in the pipeline. The selection rule is to find out where the tokens are going and choose the approach that targets that source. This exercise applies the rule to your own agent.

**Step 1: count the tools.** Note how many definitions you send and how many a typical turn uses. With 10 or more tools, or with baseline context usage that has become noticeable, tool search is worth adding. It fits best when most tools go unused on any given turn.

**Step 2: read a transcript for chains.** Look for small tool calls that repeat in sequence, such as fetching a record, then its owner, then the owner's status. Repetitive chains that could run as one batch point to programmatic tool calling, where Claude writes a single script that makes the calls.

**Step 3: compare requests.** Check whether the same definitions are sent again and again without change.

**Step 4: inspect the oldest turns.** Check whether early `tool_result` blocks still matter late in the conversation.

**Step 5: match each finding.**

| Finding | Approach | What it reduces |
| --- | --- | --- |
| Many rarely used tools | Tool search | Definitions loaded upfront |
| Scriptable call chains | Programmatic tool calling | `tool_result` roundtrips |
| Stable definitions, many requests | Prompt caching | Token cost of repeated definitions |
| Irrelevant early results | Context editing | Old `tool_result` blocks in history |